`bundle_credential` is the `type` of the object that Claude Tag's beta Create Bundle Credential endpoint returns with HTTP 200. It describes a secret that a Bundle holds for an outside service. `last_used_at` is null when the credential was never sent. For a bearer credential, `auth.headers` lists each header's `name` and never its value. A sample response:

```json
{
  "id": "apc_01SvpyRQK3nN6eH9uhRA7n1q",
  "allowed_hosts": ["api.example.com"],
  "auth": {
    "headers": [{"name": "Authorization"}],
    "type": "bearer"
  },
  "bundle_id": "capp_011CZkZjLP1cWxj5EtMmdgbq",
  "created_at": "2026-12-09T18:00:00Z",
  "display_name": "Internal billing API",
  "last_used_at": null,
  "path_prefixes": ["/api/v1/"],
  "read_only": false,
  "type": "bundle_credential",
  "updated_at": "2026-12-09T18:00:00Z"
}
```